The people-finder agent is included in the Glean plugin for Claude, where it is one of six agents. It finds people according to role, expertise, activity or organizational relationship. To do so, it uses two inputs, which are employee search and activity signals.